Matching a result to the input that it answered relies on the `uuid` of the messages your app sent through the TypeScript Agent SDK. For the message that the turn answered, `SDKResultMessage` provides `user_message_uuid`. For the full list of your messages that Claude Code answered within the turn, it provides the array `user_message_uuids`. Both are declared on success and error results alike, and since they're optional, a given result may lack them.

```typescript
import { query } from "@anthropic-ai/claude-agent-sdk";

for await (const message of query({ prompt: "Hello" })) {
  if (message.type === "result") {
    console.log(message.user_message_uuid, message.user_message_uuids);
  }
}
```